A debate coach wants the practice room on her team's website to draw a border around whoever is talking. Jin, a parent who codes, wonders which person to pick when two debaters talk over each other.

The Zoom Video SDK for Web settles that through the `active-speaker` event. Its payload is an array sorted by volume with the loudest first, so the entry at index 0 is the one to highlight. The example in the Zoom plugin's event-handling guide confirms that the array has an entry before reading it:

```javascript
client.on('active-speaker', (payload) => {
  // Array sorted by volume (loudest first)
  if (payload.length > 0) {
    const activeSpeaker = payload[0];
    highlightActiveSpeaker(activeSpeaker.userId);
  }
});
```

Jin needs no sorting code of his own. He checks `payload.length > 0`, takes `payload[0].userId`, and draws the border on that debater's tile.